**Q: What does the legal-clinic plugin count the habeas one-year clock from?**

For a § 2254 habeas petition, the federal plausibility bands in the legal-clinic plugin put the statute of limitations at about 1 year from the final state judgment or from new fact or law. The row cites 28 USC § 2244(d) and notes that tolling rules apply.

The plugin, titled Claude for Law School Clinics and published in Anthropic's claude-for-legal repository, uses such a band as a rough window: a student-entered due date outside it is flagged for re-check, and the skill does not compute the date. The student recomputes against the cited statute, and the citation is `[model knowledge — verify]` unless the supervisor has replaced it with a connector-retrieved or user-provided source.